`context` is a field of the Claude API `document` block that holds information about the document. When citations are enabled, what `context` says is passed to the model but is not cited from; citable text comes from the `source` content. Next to it, `title` gives the document's name. Both fields are optional.

```json
{
  "type": "document",
  "source": {
    "type": "text",
    "media_type": "text/plain",
    "data": "Bikes may be parked in bay C."
  },
  "title": "Parking Rules",
  "context": "Issued by the building manager",
  "citations": { "enabled": true }
}
```